**Approving every Claude Code change yourself**

Reviewing a diff and accepting or rejecting each change before it lands is possible in the Code tab of the Claude Desktop app with the right permission mode, the setting that controls when Claude asks first. In this mode Claude holds off on file edits and commands until you say yes. The mode selector calls it **Manual**, and in a settings file its key is `default`.